`BinaryContent`, in the Anthropic C# SDK, converts implicitly from both `Stream` and `byte[]`, so either value can be assigned where a `BinaryContent` is expected. It fills the `File` property of `FileUploadParams` in a Claude Files API upload through `client.Files` (SDK 12.41.0 or later, no beta header). Setting the file name and content type calls for explicit construction with `Stream`, `FileName` and `ContentType`.

```csharp
BinaryContent fromBytes = File.ReadAllBytes("manual.pdf"); // implicit conversion

var explicitContent = new BinaryContent
{
    Stream = File.OpenRead("manual.pdf"),
    FileName = "manual.pdf",
    ContentType = new("application/pdf"),
};
```